One check worth making on an Okta token URL meant for Claude API Workload Identity Federation is what follows `/oauth2/`. A usable server has an ID there, or the word `default` for the built-in server, which marks a custom authorization server (available only with API Access Management enabled in the Okta organization). If the path reads `/oauth2/v1/token` with nothing in between, the token will not work, since Okta does not publish the signing keys needed to validate it. That endpoint belongs to the Okta org authorization server.